The `pr-` prefix identifies five tools in Cotality's MCP server, the Claude marketplace listing for Cotality's property data and analytics:

```
pr-get_home_price_index
pr-get_home_price_index_forecast
pr-get_listing_trends
pr-get_market_trends
pr-get_rental_trends
```

Two of the five are named for the home price index, one for the index itself and one for its forecast. The other three are named for listing, market and rental trends.